**Success or failure after connecting Okta to Anthropic**

`Authentication failed`, delivered as a `401` `authentication_error` with no further explanation, means that Anthropic did not accept the Okta token for Claude API access. The opposite outcome is recognizable by two values: a lifetime in seconds under `expires_in`, and a token beginning `sk-ant-oat01-` under `access_token`. Both outcomes come from the same place, the response to the Workload Identity Federation exchange, which is how an Okta setup is verified.